Anthropic might not read what a customer sends back after the customer's bucket has been detached, and archiving a linked workspace is what detaches it. A platform that intends to delete an Enterprise Frontier Safeguards (EFS) customer's user profile on Claude Platform therefore holds off on archiving. All requests carrying the user profile ID are stopped first. The customer then answers, and the platform waits for closure of, any open Safety Cases.